# Briefing: What Can Shift a Private Equity Return Figure

This briefing covers the cautions built into the returns-analysis skill, which Anthropic publishes in its anthropics/financial-services repository on GitHub.

**The two measures.** MOIC, the multiple on invested capital, is Exit Equity Value / Equity Invested. IRR, the internal rate of return, is found by solving this equation for r, with an adjustment for interim cash flows:

Equity Invested × (1 + r)^n = Exit Equity Value

**Gross and net.** Claude is instructed always to present returns both gross and net of fees and carry where these are applicable.

**The equity check.** Management rollover and co-invest alter the size of the equity check, and the skill has Claude ask about them if they are relevant to the deal.

**Cash paid out before exit.** The skill states that dividend recaps and interim distributions affect IRR significantly. If any are planned, they belong in the model.

**Transaction costs.** The skill's wording is "Don't forget transaction costs". It estimates them at typically 2–4% of enterprise value and notes that they lower Day 1 equity value.

**Tax.** After-tax returns can be materially affected by tax considerations. The examples that the skill names are the choice between an asset deal and a stock deal, and a 338(h)(10) election.

The repository's README says that nothing in it is investment, legal, tax or accounting advice, and that users are responsible for verifying outputs.